**Q: Are Claude Code's keyboard shortcuts fixed? If I can change them, I assume I need to restart, and I'd like to know which file holds them.**

They are not fixed, and no restart is needed. The `/keybindings` command in Claude Code remaps any key, and the settings live-reload, which means that changes take effect while Claude Code is running. The settings are stored in this file:

```
~/.claude/keybindings.json
```

If what you want is Vim keybindings and not an individual remapping, that option is found elsewhere: open `/config` → Editor mode. For changing particular keys to suit your habits, `/keybindings` is the command to run.